**How to move off a deprecated model on Claude Models on Google Cloud (Google managed)**

These steps apply to projects that call Claude through the Google-operated offering on Google Cloud's Agent Platform.

1. **Find the deprecated IDs.** Search your code for `claude-opus-4-5@20251101`, `claude-opus-4-1@20250805`, `claude-opus-4@20250514` and `claude-sonnet-4@20250514`. All four carry an `@date` suffix. So does `claude-haiku-4-5@20251001`, but Claude Haiku 4.5 is not marked deprecated.

2. **Look up the deadline with Google.** Lifecycle dates on this offering are Google's decision, and they can differ from the Claude API schedule. Google Cloud's "Anthropic Claude models on Agent Platform" page gives each model's current retirement date.

3. **Pick the new ID.** From Claude 4.6 onward, IDs have no date. Claude Opus 5.5 is `claude-opus-5-5`, Claude Opus 4.8 is `claude-opus-4-8`, and Claude Sonnet 5.6 is `claude-sonnet-5-6`. Claude Opus 5.6 (`claude-opus-5-6`) also needs a project with data sharing turned on or zero data retention approved for that model. Without one of these, requests return a 403 error.

4. **Let Claude Code edit the project.** To migrate to a newer Opus model, enter this in Claude Code:

   ```text
   /claude-api migrate this project to the latest Claude Opus model
   ```

5. **Check the endpoint.** A regional endpoint is one tied to a single region, such as `"us-east5"`. Such endpoints serve Claude Sonnet 4.6 and earlier models only. If your client names a single region and the new model is newer than that, change the region value to `"global"` or to a multi-region value, `"us"` or `"eu"`.